**Q: Before I try the customer-support breakout in Anthropic's agent-sdk-workshop, I assumed I'd have to bring my own tickets and help articles. Is that right?**

That isn't necessary, because the breakout comes with mock data. It includes three things: a knowledge base with documented fixes, customer records that list each customer's plan tier and history, and the full ticket threads for the open tickets.

Each part gives the support agent something to work from. The knowledge base holds known answers, such as the article `kb-duplicate-charges`. The customer records let the agent check account facts, for example that the customer on ticket T-1050 is past-due. The threads show what each customer actually wrote.